Priya, a data engineer, asked Claude to look over her pipeline changes. She had installed a set of review helpers and expected one of them to start, but none did.

The PR Review Toolkit plugin (`pr-review-toolkit`), from Anthropic's `claude-plugins-official` repository, is meant to trigger the appropriate agent automatically when a question matches that agent's focus area. Its README has a troubleshooting entry for the case where a review was requested and the agent didn't run. The fix has three parts: make the request more specific, mention the agent type explicitly, and reference the specific concern, such as "test coverage".

Priya's real worry is her tests, so she can name pr-test-analyzer in her message and state the concern. The README lists this request among that agent's triggers:

```
"Review test coverage for this PR"
```